# Prompt review: tightening four requests to Claude Code

A teammate drafted four prompts for Claude Code. The reviewer compares each with an entry in the Claude Code prompt library.

**Draft: `add some tests`**
This names no file and no finish line. The library's version specifies a target and asks for the tests to be run: `write tests for app/parsers/feed.py, run them, and fix any failures`. To let tests drive new work, use `write tests for the password reset flow first, then implement it until they pass`. To close coverage gaps, use `read coverage/coverage-summary.json and add tests for the lowest-covered files until each is above 80%`.

**Draft: `make search faster`**
A measurable goal is missing. Compare `optimize the search query to bring p95 latency from 2s down to under 500ms`, which gives the metric, the current value and the target.

**Draft: `rewrite this in Rust`**
The draft doesn't say what must stay the same. `port this Python module to Rust, keeping the same public API and test behavior` does.

**Draft: `build a payments webhook`**
The repository already has a handler to imitate, so point to it:

```
look at how the existing webhook handler is implemented to understand the pattern, then build a payments webhook handler the same way
```

The same technique applies to comments (`find the public functions in src/auth/ without JSDoc comments and add them, matching the style already used in the file`) and to documents, where Claude Code reads earlier ones in a folder for structure and voice before drafting.

**Reviewer's note.** For the reasoning behind any of these, select the prompt's title in the library and read **Why this works**. The entries are drawn from Anthropic guides that include Best practices, Common workflows, and How Anthropic teams use Claude Code.